**How do I read a single workspace's rate limits from Terraform? I'm new to the Anthropic provider.**

Use the `anthropic_workspace_rate_limits` data source. It is part of the Anthropic Terraform provider, whose source address is `anthropics/anthropic`. The provider is in public beta, so breaking changes may require updates to your configuration. The data source lists the rate-limit entries of one workspace, and it needs just one argument from you: `workspace_id`, a String holding the ID of the workspace.

```hcl
variable "workspace_id" {
  type = string
}

data "anthropic_workspace_rate_limits" "example" {
  workspace_id = var.workspace_id
}
```

The results come back in `items`, a read-only list. Every other argument (`group_type`, `include_inherited` and `max_items`) is optional.